**Can we stop people from hooking a personal account up to a work connector in Claude?**

You can, using enterprise-managed authorization, which Anthropic announced in beta on June 18, 2026. The feature lets admins provision MCP connectors through the organization's identity provider (IdP), with Okta supported first. One of its options is to require that a connector only ever connects through the IdP. With that requirement on, personal accounts are kept out of work tools. Enterprise-managed authorization is available in beta on Claude's Team and Enterprise plans, and your organization needs to apply for access to it.